Teams that reach Claude through a cloud provider can supply a JSON schema for the output just as direct Claude API users can. On AWS the options are Amazon Bedrock, including bedrock-runtime, and Claude Platform on AWS. Claude Models on Google Cloud qualifies in both its Anthropic managed and Google managed forms, and Microsoft Foundry qualifies too. On each of these, and on the Claude API, the feature is structured outputs and its status is stable.